**Getting a GitLab token into Claude Tag**

With a GitLab access token in hand, an admin still has to give it to Claude Tag. That means choosing **GitLab** after clicking **Add**, pasting the token into the form, and saving with **Connect**. Self-managed instances also need their hostname under **Advanced > Allowed websites**, and a service's first credential applies to all workspaces and channels upon saving. These steps start in Organization settings, under Claude Tag, on the tab named **Claude's connectors** (https://claude.ai/admin-settings/claude-tag?access=connectors).